**Mixed models under one spending limit**

A coordinator on `claude-opus-5-6` delegates to workers on `claude-sonnet-5-6` in a Claude Managed Agents (beta) session with a budget. Each thread's usage is priced at its own served model, and those amounts draw on the one shared cap. Near the limit, two conditions can coincide: the cap is reached while some thread is waiting on an action. At the session level, the thread waiting on `requires_action` outranks the budget cap.